**Why a member ignores a custom role's default model**

If someone in a Claude Enterprise organization gets the organization's default model instead of the one chosen for a custom role, check which role they hold. Anyone who is a User, Admin, or Owner takes their default model from the organization-wide setting, whatever a custom role specifies. Custom roles, including the starting model they set for new conversations, apply only when the member's role is set to "Custom."